**Who runs the service behind your Google Cloud project?**

If Anthropic operates the Claude API that your Google Cloud project uses, the offering is Claude Models on Google Cloud (Anthropic managed). If Google operates the Claude models inside Google Cloud's Agent Platform, the offering is Claude Models on Google Cloud (Google managed). These are the two ways to use Claude through a Google Cloud project, so knowing the operator is enough to pick the right name.